Something is wrong with how Claude handles loyalty-card refunds for a car-wash chain, and the on-call developer has to find the instructions responsible. The candidates are labeled `helper`, `tools`, `documents`, `files`, `refund-handling` and `schedule-shifts`. Finding the right one means opening several of them.

This collection of Agent Skills shows three naming pitfalls. Vague names such as `helper`, `utils` and `tools` say nothing about the capability. Overly generic names such as `documents`, `data` and `files` point at a broad category and stop there. Inconsistent patterns are the third problem: `refund-handling` is a noun phrase while `schedule-shifts` is action-oriented.

The repair is to pick one pattern and give each Skill's `name` field a specific value. Using gerund form (verb + -ing), the chain ends up with names like `handling-refunds` and `scheduling-shifts`, and `documents` becomes `processing-pdfs`.